**Q: When I fill in the write-up template from `/validate-data`, a bare list of assumptions and my one main query should be enough, shouldn't it?**

The template asks for more than that. In the analysis documentation template of the `/validate-data` skill in Anthropic's Data Analyst plugin, each assumption comes with why it is reasonable, each limitation with its potential impact on conclusions, and each key finding with supporting evidence. It calls for all SQL queries used, with comments, and for caveats the reader should know before acting.

```markdown
### Assumptions and Limitations
- [Assumption 1 and why it's reasonable]
- [Limitation 1 and its potential impact on conclusions]

### Key Findings
1. [Finding 1 with supporting evidence]
2. [Finding 2 with supporting evidence]

### SQL Queries
[All queries used, with comments]

### Caveats
- [Things the reader should know before acting on this]
```